# How to use the VS Code extension features from Claude Code 2.1.286

These steps cover what the Claude Code VS Code extension gained in version 2.1.286, released September 30, 2026.

**Open Claude with no file open.** Use the "✻ Claude Code" item in the status bar. The release changed it to show in every window, so an empty editor is enough to get started.

**Compare options before you answer a question.** Claude asks questions on question cards in the chat panel. The release added option previews to these cards. Highlight a choice, and its mockup or snippet appears beside or under the options. Highlight another choice to see that one's preview.

**Look back at what you answered.** After you answer a question card, find the Questions row in the conversation. This row, also added in 2.1.286, lists each question Claude asked together with your picks.

**Keep a response in view.** Save one of Claude's responses as a bookmark. Bookmarks were new in this release, and saved responses stay visible in a Bookmarks side panel while the conversation continues.

**Interrupt a turn without losing background work.** Click Stop or press Escape. As of 2.1.286, either action ends the current turn and nothing more, and background agents go on running.

**Stop a background agent.** Because Stop and Escape leave background agents running, open the agent map and stop them there. They are stopped individually, so with three agents running you can end one and let the other two continue.